Scraped listings of Model Context Protocol servers can include entries that qualify for removal, such as malware or spam, and that nobody has taken down yet. That warning applies to data pulled from `registry.modelcontextprotocol.io`, where minimal-to-no moderation is the assumption that consumers are told to make. It follows from the disclaimer in the MCP Registry Moderation Policy: the official MCP Registry, which is in preview, gives no guarantees about moderation.